Session cost fell by about a third, quality held steady, and Claude Sonnet 5.5 no longer launched reviewer subagents in coding tests at `max` effort after one instruction was added. The main agent still sometimes starts a review round itself, just less often. Developers who want `xhigh` or `max` thoroughness aimed at the requested task can put that instruction in the system prompt:

```text
When the work the user asked for is done and its checks pass, stop and report. Don't start extra rounds of review or hardening on your own, and don't launch reviewer subagents unless the user asked for a review. If you think a deeper review is worth doing, say so at the end.
```